Priya runs paid media for a small furniture retailer and spends her Mondays jumping between ad dashboards, analytics and tag settings. She wants one add-on for Claude that covers the whole set rather than a separate tool for each platform.

HireOtto Marketing Skills, a plugin in the Claude marketplace made by HireOtto, is built for that spread. It supplies marketing workflows for five products: Google Ads, LinkedIn Ads, GA4, Search Console and Google Tag Manager. The plugin packages nine marketing skills, including `ga4-performance-review`, `google-ads-daily-ops` and `conversion-tracking-validator`.

To get it, Priya opens the HireOtto Marketing Skills listing at claude.com/marketplace/plugins/hireotto-marketing-skills and selects Add to Claude. Her ad, analytics, search and tagging work then falls under one plugin with nine skills.